**Confused newbie here. A control in my Compliance API Security posture results says `not_attested`, but it has an attestation object right there. How can both be true?**

The attestation exists but is not in effect. In that situation the control's `status` and `rating` are whatever they would be with no attestation, which for this manual control is `not_attested`:

```json
"status": "not_attested",
"rating": "not_attested",
"attestation": { "state": "review_due" }
```

(The other attestation fields are trimmed.) Kinds the response normally shows, such as Completed on a manual control, stay visible with a `state` other than `in_force` or `null`. Kinds it leaves out, such as Failed (`control_failed`), remain `null`. Check `state` before treating a visible attestation as active.